**Q: I unzipped instrument-data-to-allotrope into `~/.claude/skills/`. How can I tell Claude Code picked it up?**

Start Claude Code and run this command:

```
/skills
```

Look for `instrument-data-to-allotrope` in what it lists. That check is the last step of installing the skill, which converts raw laboratory instrument files into Allotrope Simple Model (ASM) JSON or flattened 2D CSVs. If the name doesn't appear, compare your files with the expected layout: the ZIP should be extracted into a new folder named `instrument-data-to-allotrope`, with the skill's `SKILL.md` file at `~/.claude/skills/instrument-data-to-allotrope/SKILL.md`.